Auto memory, the notes Claude writes for itself in Claude Code, is where a request to remember something ends up. Saying "always use pnpm, not npm" or "remember that the API tests require a local Redis instance" saves the item there. It doesn't go to CLAUDE.md, the instruction file you maintain. To put it in CLAUDE.md, ask Claude directly with wording like "add this to CLAUDE.md", or edit the file yourself through `/memory`.